Antwork is a social-media plugin listed in the Claude marketplace at claude.com/marketplace/plugins/antwork. According to its listing, the plugin lets users plan, draft, schedule and publish social posts from chat, and it covers 14 networks. Instagram, LinkedIn, YouTube and Google Business Profile are among the networks that the listing names.